An irrigation-planning app for orchards keeps a hand-maintained list of AWS locations from which it can call Claude on Amazon Bedrock, and checks it before each deployment. The developer evaluating Claude Platform on AWS wants to know what that list would become.

Claude Platform on AWS, which Anthropic operates, is available in all AWS commercial regions. The region goes into the base URL, `aws-external-anthropic.{region}.api.aws`. By contrast, both Bedrock integrations, `bedrock-mantle` and `bedrock-runtime`, follow the Amazon Bedrock regions list in the AWS documentation at https://docs.aws.amazon.com/bedrock/latest/userguide/bedrock-regions.html.

After a migration, the app's check becomes whether the target is an AWS commercial region. Any service left on Bedrock still consults the Bedrock list. Pinning inference to a specific geography on Claude Platform on AWS is done with the `inference_geo` parameter, set for each request.